**Q: I'm building a small HTTP wrapper for creating cloud sandboxes for my agent. How many opt-in flags does it have to attach to each request?**

Just one. Cloud sandboxes belong to Claude Managed Agents, which is in beta, and requests that use them must carry the beta header `managed-agents-2026-04-01`. No other beta header is listed as required for `type: cloud` environments, so your wrapper has a single value to manage. A beta header is how the Claude API lets you opt into features that haven't joined the standard API yet. Send the value exactly as written, date included, on the requests that create an environment and on the ones that start sessions in it. An environment is the sandbox configuration that you create once and then reference by ID from each session.